**Ten checklist questions against one lease agreement. What do I change in the block?**

*I send the same base64 PDF to Claude with a different question each time and heard prompt caching helps. How big is the edit?*

It is one added key. Prompt caching improves performance on repeated queries about the same document, and you mark the PDF for caching by adding `cache_control` to its `document` block in the Messages API request. In Python:

```python
{
    "type": "document",
    "source": {
        "type": "base64",
        "media_type": "application/pdf",
        "data": pdf_data,
    },
    "cache_control": {"type": "ephemeral"},
}
```

`pdf_data` is the base64-encoded PDF string. Watch the indentation: `cache_control` sits at the same level as `source`, as its sibling. Your question follows in a separate text block.